**I'm new to Anthropic's Terraform provider. Where do I look to see whether my external storage has begun being removed? Does every status have a field for it?**

Only one status has that field. On the `anthropic_beta_external_storage` data source, which represents a bucket in your organization's own cloud account, the read-only Boolean `removal_started` exists solely under `status.draining`, so its full path is `status.draining.removal_started`. The draining schema has it in addition to `healthy` and `last_checked_at`, the two attributes about the bucket's latest recorded check. By comparison, `status.active` and `status.available` have `healthy` and `last_checked_at` and no `removal_started`. Whichever status you read it from, `healthy` can stay `true` after the bucket stops working, so it isn't meant for monitoring.